Lucía is a biologist who is new to programming and is building an analysis script with Claude Code. She relies on the back-and-forth: she wants to be asked when her request is unclear and to see a plan first. A labmate suggests a change that makes sessions halt less often, and she wonders if it suits her.

The labmate means `permissions.denyInsteadOfPrompting`. Set to true, it denies a tool call that would have waited at a permission prompt and lets the turn continue, so unattended sessions stop less often. It has a second effect, though: it also takes away Claude's question and plan tools. Anthropic's advice is to leave it off when you want Claude to ask.

Since Lucía wants Claude's questions, she does not set `permissions.denyInsteadOfPrompting` to true.